Giving a Claude Code session a display name when it starts, reacting once compaction has finished, and choosing the model effort level each got a tool in release 2.1.76. The startup name is set with the `--name <name>` flag or its short form `-n`. The hook that fires after compaction is `PostCompact`, and the slash command for the effort level is `/effort`.